**I clicked Install GitHub App while setting up Claude Code Review and a GitHub tab opened. What am I supposed to do there, and am I done once it installs?**

On GitHub's install page for the Claude GitHub App, select the GitHub organization that owns your repositories, choose which repositories the app may access, and approve the permissions it requests. You need to be an Owner of that GitHub organization. After the install, the tab returns to Claude, and there may be one more click: if you see a Finish connecting GitHub button, press it, because that links the installation to your Claude organization. Then switch back to the admin page's tab, where the list in the "Add a repository" dialog refreshes.